`gcnew String` builds a managed `String^` from native character data in C++/CLI. A `wchar_t*` needs only `gcnew String(name)`. A UTF-8 `char*` takes the longer form `gcnew String(name, 0, strlen(name), System::Text::Encoding::UTF8)`. In the Zoom plugin's Windows Video SDK guide, both conversions test the native pointer first and give back `nullptr` when it is null.

```cpp
String^ GetName() {
    const wchar_t* name = m_pNative->getName();
    return name ? gcnew String(name) : nullptr;
}
```